**Three routes into one account: comparing the checks on a connector's test page**

Sign-up from your connector, in the Signing in with Claude beta, adds a dialog box to Claude that offers **Continue with Claude** when a person adds your connector. The connector's test page on claude.ai lets you walk three routes through that dialog box in order.

| Route | Starting state | What you click | Expected result |
| --- | --- | --- | --- |
| New user | No account in your product, browser logged out | **Connect**, then **Continue with Claude** | The same pages as on your test server |
| Returning user | Logged out of your product | **Test again**, then **Continue with Claude** | The same account as before |
| Your login page | Logged out of your product again | **Test again**, **Use a different login**, then your Claude sign-in button | Your login page appears, then the same account as before |

On every route, complete the connection after the final click. The second and third routes differ in where the person signs in, one through Claude's dialog box and the other through your own login page, yet both should end at the account that the first route created.

Repeating the routes is possible because the test page displays the dialog box at each click of **Connect** or **Test again**. None of this starts a review. Run the checks before asking Anthropic to turn on the dialog box, because afterward it can't be limited to testers.

To reach the page, open the OAuth app's **Settings** tab in the Claude Console and find the connector under **Connectors**. Click **Test sign-in** on its row to test as the account you use in the Console. For a different Claude account, select **Copy test link** from the row's menu and open the link as that account.